The `disable` skill in the legal-builder-hub plugin of Anthropic's claude-for-legal GitHub repository sets two limits on what Claude may switch off. First, only community skills installed through this hub qualify, and Claude is told to verify that by consulting the install log and the installed table in CLAUDE.md, the same check that uninstall uses. Second, a skill belonging to a first-party plugin must never be disabled. The skill's safety rules describe that case as "Off-limits."